`sandbox.network.allowedDomains`, the Claude Code list of domains pre-allowed for sandboxed commands, can go in any of the four settings files: user (`~/.claude/settings.json`), project (`.claude/settings.json`), local (`.claude/settings.local.json`), or the managed settings your organization deploys. Project and local settings are subject to limits. When `sandbox.network.allowManagedDomainsOnly` is set, only the entries in managed settings count.